**Question:** A profile came back `disconnected` with reason `revoked_by_admin`. So one of *our* admins cut this customer off? Nobody here admits to it.

**Answer:** Nobody on your side did. In Claude Platform OAuth linked billing (beta), a `last_revoked_reason.type` of `revoked_by_admin` points at the customer: a member of the customer's organization with the Admin or Billing role unlinked your app. If your organization or your back end had ended the link, the value would be `revoked_by_app_owner`.

Both appear on a `disconnected` user profile returned by `GET /v1/user_profiles/{id}`. They are examples rather than a full list, so write your code to cope with a reason it doesn't recognize.